**Inactivity rules for MCP Members and Maintainers**

Emeritus status, which carries no duties or privileges, may be applied to inactive role-holders in the Model Context Protocol (MCP) project. Members may be moved to it after 3 months with no contributions, and on return they go through a simplified re-familiarization. Maintainers may be moved to it after 6 months with no contributions, following Core Maintainer review, and the move revokes their merge rights. Returning Maintainers repeat the security and governance onboarding.